Swapping one Claude model for another can shift the effort level a request runs at, up or down by a level, with no other edit to the code. The cause is that Claude models do not all share one default effort. Requests exposed to this shift are those that never set the `effort` parameter, which is why a cost review checks whether it is set.